**Questions about reusing saved Claude Haiku conversations and logs**

*Our archive stores message text together with token counts from Claude Haiku 4.5. Are the counts useful for Claude Haiku 5.5?*

Not as they stand. The two models split text into tokens differently: Claude Haiku 5.5 adopts the newer tokenizer found in Claude 4.7 and later models, while Claude Haiku 4.5 uses an earlier one. Any stored number that is expressed in tokens describes the old model.

*Does the new tokenizer mean that our storage schema must change?*

The tokenizer doesn't require it. It has no bearing on how Claude API requests and responses are structured. What shifts on the move from Claude Haiku 4.5 is everything counted or budgeted in tokens. A separate change does touch parsing: Claude Haiku 5.5 has adaptive thinking on by default, so a response can begin with `thinking` blocks, and code should pick content blocks by `type` instead of by position.

*Can we send saved `thinking` blocks back from any account?*

No. A thinking block is a content block produced when the model thinks, and one that comes from Claude Haiku 5.5 works only in the account that produced it or in an account linked to that one.

*We have a single account. Do we need to do anything about that rule?*

No. It concerns only applications that both store conversations and later replay them through a different account.

*We do replay through a different account. What is the fix?*

Send each stored conversation back through the account in which it was produced. Also keep the conversation append-only whenever thinking blocks are returned, because changing earlier turns invalidates thinking blocks on Claude Haiku 5.5.